**Q: Our developers sit in an on-premises office. Will the Claude apps gateway Terraform module for AWS set up a VPN so they can reach it?**

No. The module in `examples/gateway/aws/terraform` (anthropics/claude-code) puts the gateway behind an internal Application Load Balancer whose security group admits only the range in the `corporate_cidr` variable, and only on port 443. Getting from on-premises to that ALB depends on routing into the VPC that you already have, such as Direct Connect or a VPN. That plumbing belongs to the operator or the network team, and the module does not create it. You set `corporate_cidr` in `terraform.tfvars` along with `region`, `vpc_id` and `private_subnet_ids`.